Multilingual support with Claude covers conversations in over 200 languages. For a business building customer support chat, this means there is no need to create a separate chatbot for each supported language or to set up an extensive translation process for each one. Anthropic's customer support agent guide lists the need for scalable multilingual support among its considerations for choosing Claude over other large language models (LLMs).